Workspace limits on Claude Platform are custom spend limits and rate limits set for an individual workspace, which is a division of API usage within an organization. They protect against overuse and help distribute resources fairly. Their effect goes in one direction only: a workspace limit can hold a workspace under the organization's limits, but it has no power to raise those limits.